**`--format json` and `jq -e` for MCP Inspector CI assertions**

`--format json` makes the MCP Inspector CLI produce JSON output, and piping that output to `jq -e` turns a finding about a Model Context Protocol (MCP) server into a CI (continuous integration) assertion. Run the CLI with `--stored-auth-only` as well, so that a missing token fails fast. This is the final step of the Inspector's development loop.

```bash
mcp-inspector --cli <target> --method tools/list \
  --format json --stored-auth-only | jq -e '<filter>'
```

`<target>` is a stdio command or `--server-url <url> --transport http`, and `<filter>` is the jq expression for the condition being asserted.